**Sessions as stateful resources in Claude Managed Agents**

A session in Claude Managed Agents (beta) is a stateful resource, and that includes sessions with mounted GitHub repositories. Its transcript persists until the developer deletes it. These data handling terms are listed for three endpoints: `/v1/agents`, `/v1/sessions` and `/v1/environments`.